**The log says `init completed successfully`: what to retire next**

After the setup component of a Claude Enterprise MCP tunnel passes under the **Setup token** option, one credential has no remaining use: neither the live install nor later certificate renewals depend on it. Leaving it active carries risk, because until revocation or expiry its holder can both add and revoke certificate authorities (CAs) on the tunnel. An Owner or Primary Owner should revoke it right away from the tunnel's page in claude.ai, under **Setup tokens**. That credential is the setup token.